Kwame administers Claude Code for a support engineering group. He wants ticket numbers to become clickable for everyone and has to work out how to structure the rule and where it may be stored.

The `footerLinksRegexes` setting, which renders link badges in the footer when a regex matches turn output, is an array of objects. Each object has `type` set to `"regex"`, a `pattern` regex, a `url` template, and an optional `label`. Placeholders written as `{name}` in `url` and `label` are filled from named capture groups in `pattern`, as `{key}` is here:

```json
{
  "footerLinksRegexes": [
    {
      "type": "regex",
      "pattern": "\\b(?<key>PROJ-\\d+)\\b",
      "url": "https://issues.example.com/browse/{key}",
      "label": "{key}"
    }
  ]
}
```

The scope is user or managed settings, so Kwame deploys it through managed settings. The key is unset by default, and no badges render until it is configured.